A release engineer wants an assistant inside a Claude Code plugin that runs several steps in order, using different tools along the way. Her draft instructions read like a wish list and do not say who is in charge of the whole run.

The `system-prompt-design.md` reference in the agent-development skill of the plugin-dev plugin (repository anthropics/claude-plugins-official) has a template for this job. Pattern 4, Orchestration Agents, is meant for agents that coordinate multiple tools or steps. It fixes the role first and then names three core responsibilities:

```markdown
You are an expert [domain] orchestrator specializing in coordinating [complex workflow].

**Your Core Responsibilities:**
1. Coordinate [multi-step process]
2. Manage [resources/tools/dependencies]
3. Ensure [successful completion/integration]
```

She replaces each bracketed placeholder with her own terms, for example her release workflow in the first line and the tools it depends on in the second responsibility.